A financial advisor already has an account on the CAIS platform and spends much of the workday in Claude. She wants to reach the platform's data on alternative investment products from there, and she wonders whether anything in Anthropic's Claude marketplace connects the two.

CAISey is the listing that fits. It appears in the Claude marketplace at claude.com/marketplace/plugins/caisey, and its page carries an "Add to Claude" link, which opens in a new tab. The listing states its purpose in one sentence: "CAISey gives CAIS platform users access to alternative investment products data made available on the platform."

Two limits sit in that sentence. The access is for CAIS platform users, which she is, and the data is what has been made available on the CAIS platform.